**I'm on our Enterprise plan and set a Gmail tool to Always allow, yet Claude still asked before sending. Is something broken?**

That can be normal behavior. **Always allow** is a tool permission that lets Claude use a Gmail connector tool without asking, but on Team and Enterprise plans Claude can still ask before it makes an email change. The same holds in the **Auto** permission mode.

Those two plans differ in one more way: an Owner or Primary Owner can limit the approval choices for the connector. When Claude does ask, read the request and select **Allow once** to approve that change.